**Briefing: Cursor and Its Work With Anthropic**

*What Cursor is.* Cursor is an AI-native coding platform. It helps engineers, and also less technical builders, ship quality code through agents. Michael Truell is its co-founder and CEO. He started coding at age 12 and fell in love with building without barriers, and Anthropic's profile of him says that Cursor exists to give that feeling to everyone who writes code.

*Where the profile appears.* Truell is featured on Anthropic's "Problem Solvers" page at claude.com/problem-solvers. That page presents unscripted conversations between founders who build on Claude and the Anthropic engineers deeply embedded in their work. Alongside Cursor, it features leaders of Legora, Lovable, Replit, Cognition and Genspark.

*Growth.* By the Problem Solvers account, Cursor was 15 people in a room two years before the profile and had since reached 700 people. At that size it was serving over 60% of Fortune 500 companies. Cursor worked with Anthropic for most of that two-year run, and Anthropic describes the two companies as having grown alongside each other, each pushing the other forward.

*Truell's view of Anthropic.* The quotation that accompanies his profile is about Anthropic's conduct as a company: "One of the things we really appreciated about Anthropic is how committed the company is to principles. It extends to how you serve customers." In Truell's telling, the commitment to principles also shows up in the way Anthropic treats customers.